**Why sessions can be interrupted when runners move to a new Claude Code**

Sessions are interrupted when the runner they're on is replaced while running, and replacement is how a runner gets a newer Claude Code. After each swap, confirm that the new runner actually uses the proxy. Sequence matters as well: no runner should be updated while some copy of the proxy still awaits its own update. This proxies-first, runners-second order is the procedure for updating a self-hosted Agent Proxy deployment.